Tomás runs training for a trade association and is about to ask Claude for a planning workbook for a new skills program. His worry is a plan that looks tidy but falls apart in practice, with activities that don't lead to the promised outcomes and obvious obstacles left unconsidered.

Before sending the request, he can choose a higher effort level in Claude's model menu. A higher effort level helps Claude develop a more sophisticated program framework because of the work done before the toolkit is built: Claude plans the structure, considers implementation challenges and tests the logic connections. Those connections are the links Tomás is concerned about, from inputs and activities through to outcomes. He opens the model menu, selects the higher effort level, and then submits his program description with the list of sheets he wants.